Frontier models can now take in threat intelligence, generate candidate detections, hunt for matches and tune which detections fire, and they can run that whole sequence end-to-end, according to Anthropic. Security teams looking to respond to incidents faster are therefore advised to hand the process to models. In its post "Preparing your security program for AI-accelerated offense," Anthropic words the recommendation as "Let models drive the detection flywheel."